# Code review: a Claude Code plugin targeting 2.1.295

The pull request adds a plugin with a command hook, a mod (extension code that calls Claude Code's `$` API) and a subagent definition. The comments refer to Claude Code 2.1.295 (October 8, 2026).

**On the hook.** It is meant to reject bad edits, yet a crash or timeout in the script lets the edit through. The release added an option for command and HTTP hooks:

```
onFailure: "block"
```

With it, the action is blocked when the hook can't start, times out, or exits with an unexpected code. Please add it.

**On the mod's alert.** Use `$.ui.notify`, which was added in this version. It raises a native notification through the user's own notification setting and says which channel sent it.

**On the mod's list.** Each row is split into a button and a separate label. `Button` gained children, which may be strings or `Text`, so a row can be a single pressable holding a chip or a dim detail.

**On the subagent.** Its `skills` field names 40 skills. The release capped preloading at 32 skills, each loaded once. The other eight remain usable if the subagent has the Skill tool to invoke them.

**On the README.** There is no install line. `claude plugin validate` prints one to paste, but CI will stay green, since this advice never changes the exit code, even with `--strict`. When testing with `claude plugin install`, `enable`, `disable` or `marketplace add`, watch for the new warning that the settings file being written does not load.